The IT director of a regional bank brings a dashboard to the quarterly leadership meeting. It shows how many employees hold a license for the new AI tool and how often they sign in. The chief executive asks whether the rollout is working, and the dashboard has no answer.

This gap is the premise of Anthropic's webinar "Measuring AI Fluency at Your Organization," scheduled for October 13, 2026. Anthropic's description puts it this way: "seat counts and logins don't tell you whether your people are actually getting good at it." Those figures record usage, and the webinar's position is that usage numbers alone do not capture AI Fluency. The listed topics included what AI Fluency is and why usage falls short of it, and the session with Anthropic's Kristen Swanson was billed as covering what to look at beyond usage.